**Git providers and pushes from HIPAA cloud sessions**

**Git providers**, a page in Organization settings, is where a Claude Enterprise organization links its GitHub organization. Under the unified HIPAA configuration, that link determines where Claude Code cloud sessions can push. A push to a github.com repository is refused when no Claude GitHub App installation that the organization linked under **Git providers** covers the repository. A push is also refused whenever the repository is public. Both limits continue to apply after an Owner turns cloud sessions on.